An engineering manager has just spent months getting her team's first automated assistant live for a customer, and her boss asks whether the next ones will take as long. JAKALA's record, reported in Anthropic's case study, shows how the timeline shortened for one company. The Milan-headquartered data and AI firm builds its production agents, meaning agents deployed in client environments, on the Claude Agent SDK.

JAKALA's first production agent took about a quarter to go from design to live client deployment. The second took half that time. By the fifth iteration the team had a repeatable pattern, which now ships new production agents into client environments in weeks. The manager can point to that sequence as JAKALA's own experience, in which the repeatable pattern arrived after several builds and was not in place for the first.